To hide the wait, the makers of a bedtime-story app built a fake typewriter effect. Their server requests a whole story from the Claude Messages API, waits until it is finished, and then reveals it letter by letter. Children still look at a blank page for the entire generation time before the animation starts.

Streaming removes the need for the trick. With streaming enabled, the model starts sending its response before the full output is complete. The Messages API delivers a streamed response incrementally, and the transport is server-sent events. The app can process each piece as it arrives and update the page in real time, which can significantly improve perceived responsiveness. The metric to watch is time to first token (TTFT), the time from sending the prompt until the first token is generated. Implementation details are at https://platform.claude.com/docs/en/build-with-claude/streaming.